# Worktree hooks over the life of a Claude Desktop SSH remote session

In a Claude Desktop SSH remote session, the Claude Code engine runs on a remote host rather than on the user's device. A hook is a command that runs at a defined event. Two hooks on the host mark the beginning and end of a session's working folder: `WorktreeCreate` and `WorktreeRemove`.

**At the start.** A user who begins a remote session with **Worktree** turned on causes Claude Desktop, by default, to run the host's `WorktreeCreate` hook. The folder that the hook creates becomes the session's working folder. A failing hook prevents the session from starting. This behavior needs a Linux host and Claude Desktop 18.57950.1 or later.

The hook executes as the SSH user and outside the sandbox. For that reason, administrators should check the hooks on their hosts before devices update to a version that runs it.

**At the end.** Three events can follow, and they don't behave alike:

| Event | Does `WorktreeRemove` run? |
| - | - |
| The user deletes a session that works in a folder `WorktreeCreate` made | Yes, in Claude Desktop 19.28495.1 or later, unless the folder is a Git worktree with uncommitted changes |
| The user clicks **Delete folder** on an archived session and confirms | Yes, in Claude Desktop 19.39161.0 or later, on installs without the Enterprise Admin Console |
| Automatic deletion | No |

When the `WorktreeRemove` hook runs, it can delete the folder that the session worked in.